A dashboard for a greenhouse irrigation agent shows a reasoning panel at every step. After the agent reads a soil-moisture value, the panel is sometimes blank, so the developer raises Claude Sonnet 5.5 to `max` effort expecting to fill it.

No level promises that. Effort, set in `output_config.effort` on a Messages API request, controls how much work Claude puts into a response. Under adaptive thinking, the default on Claude Sonnet 5.5, higher effort makes thinking more likely and longer. In a tool-use loop, however, a follow-up request that only processes tool results can skip thinking at any level, `max` included.

The dashboard should treat a step without a thinking block as normal and hide the panel. For Claude Sonnet 5.5, use `xhigh` or `max` only where evals show a quality gain.